Claude's web search can extend sales preparation to the competition. When a buyer is also evaluating a rival vendor, Claude can research that competitor's current positioning and messaging and write a comparison document. The document covers where the seller genuinely wins on this buyer's priorities, how to differentiate without attacking the other company, and specific language for handling "how are you different from them?" questions.